**Support reply: picking a replacement model for programmatic tool calling**

*Customer message:* "Our Messages API requests use Claude Haiku 4.5 with `code_execution_20260120`. The tool version is accepted, yet we can't get Claude to call our tools from code. We deploy on both the Claude API and Claude Platform on AWS. Which models should we consider?"

*Reply:* What you describe, Claude calling your tools from code in the code execution container, is programmatic tool calling. Claude Haiku 4.5 accepts `code_execution_20260120` and later tool versions but doesn't support this feature, so the fix is a model change.

Staying in the Haiku family leaves one option. Claude Haiku 5.5 is the only Haiku model listed for programmatic tool calling, and it is listed on every supported platform.

Sonnet gives you four candidates: Claude Sonnet 5.6, Claude Sonnet 5.5, Claude Sonnet 5 and Claude Sonnet 4.6. Among 4.x Sonnet versions, only 4.6 qualifies.

Opus offers seven: Claude Opus 5.6, 5.5, 5, 4.8, 4.7, 4.6 and 4.5. Nothing below Claude Opus 4.5 is on the list.

Your two-platform setup doesn't narrow these choices. The same 15 Fable, Opus, Sonnet and Haiku models are listed on the Claude API, Claude Platform on AWS, Claude Models on Google Cloud (Anthropic managed) and Microsoft Foundry (hosted on Anthropic). The lists differ only in Claude Mythos models, so any Haiku, Sonnet or Opus model named above as supported works in both of your deployments. Keep the code execution tool at `code_execution_20260120` or later after switching.